**gnomAD, cBioPortal, JASPAR: all under one genetics plugin in Claude Science, right?**

No, those three sit in three different plugins, all within the **Claude Science: Life sciences** set in Claude.

gnomAD is part of Human genetics, along with BioBank Japan, ClinGen, FinnGen, and GWAS Catalog. cBioPortal is in Cancer genomics, which also covers CIViC, ClinicalTrials.gov, and PubMed. JASPAR belongs to Gene regulation, together with Rfam, UCSC Genome Browser, and UniBind.

For a project that draws on gnomAD, cBioPortal and JASPAR together, the relevant plugins are Human genetics, Cancer genomics and Gene regulation respectively.